**Q: Does the backlink gap skill in Semrush Skills - Automations.app run automated outreach to sites for me?**

It does not. The `semrush-backlink-gap` skill, included in the Semrush Skills - Automations.app plugin on the Claude marketplace, is described as working "outside automated outreach." Its job has two parts: planning a Semrush Backlink Gap analysis, and manually qualifying relevant referring domains, meaning the websites that backlinks come from. The emphasis in the listing is on manual qualification and on relevance. For reviewing findings from Semrush's Backlink Audit, the plugin has a separate skill named `semrush-backlink-audit`.